**Q: Generating a certificate authority again feels like busywork. Our old CA hasn't expired, so can the MCP tunnel that replaces the compromised one in Claude Enterprise keep it?**

No. The replacement needs a new certificate authority (CA) and new tokens. An intruder who holds the connect token and a certificate's private key from your tunnel stack can run a proxy that Anthropic trusts and read your requests.

That is also why the response has you delete the stored credentials before you install: a new install must not use the old CA again. On Helm, they're in Secrets such as `mcp-tunnel` and `tunnel-connect`. On Docker Compose, they're in the `data/` directory. If your security team needs evidence, put one copy in encrypted offline storage before you delete anything.